An agency maintains a furniture retailer's storefront in PHP and its back-office services in Java. The team wants a shopping chat that looks up stock through tools and displays Claude's reply progressively, and it has to decide which codebase should host it.

SDK support settles the question. The Claude SDK tool runner is a beta helper that executes tools when Claude calls them and manages the conversation loop. It can stream, handing back each turn's response as incremental events, in six SDKs: Python, TypeScript, C#, Go, Java and Ruby. The PHP SDK does have a tool runner, but streaming is not currently available with it.

For progressive output through the tool runner, the agency should build the chat in its Java service, where `runner.streaming()` returns a stream for each turn. A PHP version could still run the tools, without streamed events from the runner.